**Q: Two sign-in questions about Claude Code in VS Code. Does signing in with Console always create an API key? And how do I finish an MCP server sign-in from a WSL window?**

Claude Code 2.1.325 (November 13, 2026) addressed both in the VS Code extension. It added a Console sign-in that creates no API key, so the answer to your first question is no. For the second, it added a field where you paste the redirect URL when signing in to an MCP server from the panel. That field was added for SSH, WSL and container windows, so in your WSL window, paste the redirect URL there.